**Q: I have a Claude API citation with `start_block_index` 2 and `end_block_index` 3. That's two blocks, numbers 2 and 3, right?**

It is one block. In a Messages API citation of type `content_block_location`, both indexes point into the cited source's `content` array and count from 0. `start_block_index` is the first cited block, while `end_block_index` is exclusive, meaning that the block at that position is not part of the range. Your citation therefore covers only index 2, which is the third block.

The end index is always greater than the start index. A single-block citation follows the rule `end_block_index = start_block_index + 1`, and a citation covering indexes 2 and 3 would have `end_block_index` equal to 4.